Every web search made by a car dealership's inventory agent comes back with nothing, and so does every attempt to fetch a page. The developer suspects a broken tool, but the cause is a setting he chose himself: the agent's Claude Managed Agents environment, the cloud container where its tools run, uses limited networking.

That limit applies to web search and web fetch as well. When no `allowed_hosts` are set, the two tools return no search results and no pages. The quickstart configuration for the Anthropic Terraform provider (in beta) handles this by switching both tools off in `anthropic_beta_agent`, and the dealership can do the same:

```hcl
tools = [
  {
    agent_toolset_20260401 = {
      configs = [
        { web_search = { enabled = false } },
        { web_fetch = { enabled = false } },
      ]
    }
  },
]
```

Here `agent_toolset_20260401` is the built-in toolset, and each entry in `configs` disables one of its tools.